`--continue` makes Claude Code pick the most recent session recorded under the directory you start from:

```bash
claude --continue
```

On Claude Code v2.1.359 or later, interactive mode widens the choice. It can also pick a more recent session that started in that directory and crashed in a worktree under `.claude/worktrees/`. A worktree is a separate git working directory with its own files and branch.